**Q: Our provisioning scripts create Claude workspaces, but then a person edits each one's limits in the Console, and nobody is sure they still match the plan. What can be scripted here?**

Both steps can, through the Rate Limits API in the Claude Platform Admin API. Your provisioning code can set and clear each workspace's limits itself, which removes the manual Console edit. It can also audit the result by reading the workspace overrides (limit values stored on a workspace) and verifying that they match what your automation expects.

A third job fits the same tooling: reviewing headroom. Pull past usage from the Usage and Cost Analytics API and compare it with the configured limits that the Rate Limits API returns. The Rate Limits API endpoints require Admin API credentials.